**Moving the openshell-policy reference to another OpenShell release**

To target an NVIDIA OpenShell release other than `v0.1.2`, a developer working with the openshell-policy reference in anthropics/claude-quickstarts has two things to do. The protocol definition files for the wanted release tag are copied into `managed-agents/self-hosted-sandboxes/openshell-policy/third_party/openshell/`. Because the Python gRPC client in `src/cmapolicy/_proto/` is generated from those files, it has to be generated anew once they are in place. That regeneration is done by running `scripts/gen-proto.sh` again.